# Design note for administrators: who gets the renamed-folder prompt in Claude Desktop

Claude Desktop can find a connected folder after a rename or move and ask the user whether a cloud session should keep it, so the user doesn't have to connect it again. Whether people in an organization see this prompt depends on four things.

**Operating system.** The feature works on Macs with macOS 14 or later. Users on macOS 13 or earlier, Windows, or Linux are never asked.

**Hosting and version.** Claude Desktop 6.6395.0 is the minimum for cloud sessions that Anthropic hosts. If the organization hosts sessions on its own servers, that version is not enough and a newer one is required.

**Connection history.** Updating the app doesn't cover existing connections. What counts is the version that last connected the folder. If that version had no prompt, Claude Desktop won't ask about the folder, even when the user has since updated.

**Deployment and kind of work.** An organization that deploys Claude Desktop with its own model provider, and doesn't host sessions on its own servers, gets no prompt. No prompt appears while Claude is running a scheduled task either, so moving a folder that such a task uses leaves Claude unable to reach it.

Organization policy also plays a part, because a folder moved into a folder the organization doesn't allow produces no prompt.

For support staff, the instruction is the same whenever Claude Desktop doesn't ask: have the user connect the folder to the session from its new location.